Netlify sets the cross-origin isolation headers for a Zoom Meeting SDK Web app through a `_headers` file created in the publish directory. The Zoom plugin in Anthropic's knowledge-work-plugins repository gives this content, which enables SharedArrayBuffer, the web API for shared memory in JavaScript:

```
/*
  Cross-Origin-Opener-Policy: same-origin
  Cross-Origin-Embedder-Policy: require-corp
```

Google App Engine takes the same two headers in a different place, under a handler's `http_headers` key in `app.yaml`.